Kwame writes his Claude messages in Python as plain strings, like `"content": "Hi there!"`. Now he wants Claude to reuse its work on a long repeated message, and he cannot find any place in that string to mark it.

There is no such place: the shorthand string form cannot carry a prompt cache breakpoint. Prompt caching requires the longhand form, where `content` is a list of blocks and the breakpoint sits on a block as `cache_control`:

```python
user_message = {
  "role": "user",
  "content": [
    {
      "type": "text",
      "text": "Hi there!",
      "cache_control": {"type": "ephemeral"}
    }
  ]
}
```

Kwame rewrites his message in this shape and swaps in his real text. "Hi there!" only illustrates the structure; it is far too short to be cached, since the minimum depends on the model and is 4,096 tokens for Claude Haiku 4.5.